**Default validation and invalid tool arguments**

The Anthropic API's default JSON validation, active when fine-grained tool calling is not enabled, catches invalid JSON in the tool arguments that Claude streams. An example is `"word_count": undefined`, where a number was expected. On catching such an error, the API may wrap the problematic values in strings. The wrapped result might not match the schema that the application expects for the tool.